**Referee comments on an internal report recommending Claude subagents**

The report proposes Claude Opus 5.5 as an orchestrator, the model that runs the loop and delegates, with Claude Haiku 5.5 subagents on Claude Managed Agents. It needs five revisions.

1. **The baseline is a single point.** The report compares the new setup only with Claude Opus 5.5 at default effort. A multimodel configuration has to beat the single model's whole plot of score against spend across effort levels.

2. **Success is undefined.** Each task needs an outcome check, such as tests passing, a ticket closed or a correct row count, with cost per task recorded beside the score.

3. **The closest published result is missing.** On Anthropic's internal coding benchmark on Claude Managed Agents, Claude Haiku 5.5 subagents under Claude Opus 5.5 at `medium`, with a short delegation prompt, lowered cost per attempt by 32% and the pass rate by about 4 percentage points (95% interval 1.3 to 7.1). Mixing `low` and `medium` effort with no subagents would land at about the same place for that cost. Please run the lower-effort comparison first.

4. **The long-tail argument is overstated.** Anthropic's finding in favor of delegation on routine work with a long cost tail, measured on earlier models, covered only problems that the delegated configuration answered correctly in every run. Accuracy must be measured here, not assumed.

5. **The cost column may be distorted by caching.** Most input tokens in an agent loop should be cache reads. The logs show `cache_read_input_tokens` well below `input_tokens` plus `cache_creation_input_tokens`, so please verify that prompt caching is engaged and that the prefix is unchanged between requests.

The report should also stop treating Anthropic's figures as forecasts. They used list prices at measurement time, drift with models and prices, and vary with escalation rate, transcript length and task splitting.